During incident response, a platform team watches code suggestions stream in and wants them sooner. The engineering manager is willing to pay more for speed but doesn't want to trade away quality.

Fast mode in the Code tab of Claude Desktop matches that request. Version 20.10192.0 (2026-12-29) added it for third-party (3P) deployments: faster output at the same model quality, for a higher price. An administrator offered it by setting `supportsFastMode` on models in `inferenceModels`, the deployment's model list. That applied only to models for which the provider had fast mode: on the Claude API, on a gateway, or, for some models and regions, on Vertex AI. If the team runs on Vertex AI, the administrator should confirm that its model and region are covered before setting `supportsFastMode`.